**Worked example: workflow runs with a predefined agent and no inline agents**

A team manages a Claude Managed Agents agent with the `anthropic_beta_agent` resource from the Anthropic Terraform provider, which is in public beta. The agent should be able to start workflow runs. The plan of each run should be able to use a reviewer agent that the team has already declared as `anthropic_beta_agent.reviewer`, and it should not define inline agents.

The relevant attribute is `multiagent.multiagent_20261001.workflows`. It offers two optional nested attributes: `disabled`, which has no fields, and `enabled`, which can hold `inline_agents` and `predefined_agents`, both optional. The team uses `enabled`:

```terraform
multiagent = {
  multiagent_20261001 = {
    workflows = {
      enabled = {
        inline_agents = { disabled = {} }
        predefined_agents = [
          { agent = { id = anthropic_beta_agent.reviewer.id } }
        ]
      }
    }
  }
}
```

The `inline_agents` line has to be written out because a run's plan can define inline agents by default. The switch is expressed through `disabled` or `enabled`, two optional nested attributes that are empty blocks, which is why the value is `{ disabled = {} }`. The `inline_agents` attribute under `subagents.enabled` uses the same two empty blocks.

The `predefined_agents` list names the predefined agents available to a run's plan. It defaults to null, which means no predefined agents, just as an empty list does. The reviewer takes one of at most 20 places in it.

Should the team later want inline agents back, deleting the `inline_agents` line would not do it, since removing the attribute from the configuration keeps the current value. The team would write `inline_agents = { enabled = {} }` instead.